**Sorting photos by an embedded capture date**

An app that asks Claude Sonnet 5.6 to order a set of photos by the capture date embedded in each file is asking for data the model was never given. The same is true on every Claude model with vision. The app has to extract the dates itself and include them in the prompt text. The reason is how Claude vision treats image metadata: Claude neither receives it nor parses it.